Choosing between a personal and a project-based Skill in Claude Code comes down to a folder. Put the Skill's directory under `.claude/skills/` to tie it to a project, or under `~/.claude/skills/` to make it your own. For passing a Skill to other people, Claude Code plugins offer a further route. These options make up the sharing scope of custom Agent Skills, the filesystem-based instruction packages that Claude Code supports.